**Q: My room booking CLI is logged in with my admin account. I only ever ask Claude Code to make bookings, so does the login matter?**

It matters, because Claude's reach through a command line tool (CLI) is as wide as the CLI's saved sign-in. If your admin account can cancel any booking, Claude can cancel any booking as well. Claude Code can also run commands on its own. Sign the CLI in with an account that can do only what Claude needs, which for you means one that can make bookings without the admin's power to cancel anyone's.